**Getting a tax number onto a Claude subscription from the start**

Someone who wants a tax number attached to a Claude account from the first day can sometimes supply it while subscribing. Whether that is possible comes down to where the person is located. For people whose location qualifies, the Pro, Max and Ultra signup flows include a chance to enter the number, and Claude calls it the Tax or VAT ID.